**What does my app have to handle if I pick the `auto` policy?**

I'm wiring up a Claude Managed Agents agent in C# and was told to use "auto" permissions for the toolset. How is that written, and is there more to it than the setting?

**Answer.** The policy goes in the toolset's `DefaultConfig`:

```csharp
using Anthropic.Models.Beta.Agents;

var toolset = new BetaManagedAgentsAgentToolset20260401Params
{
    DefaultConfig = new() { PermissionPolicy = new BetaManagedAgentsAutoPolicy() },
};
```

There is a second part. With `auto`, a tool call can pause until it is approved, and your application answers from the loop that reads the session's event stream. The reply is a `BetaManagedAgentsUserToolConfirmationEventParams` with `Result` set to `"allow"` or `"deny"`. Ask a person or apply your own rule; deny when nobody is watching the run, and never allow every paused call. These APIs are in beta.